Accuracy in the Claude Cookbook content moderation notebook means that the verdict matches a label. After fields are extracted from a submission and the rules are evaluated into a verdict `v`, the Python code tests the decision against the sample's expected value and collects the IDs of fired rules. The labeled submissions, several with creative images, come from each domain's `samples.jsonl`.

```python
v = evaluate(doc["rules"], f, s["context"])
ok = v.decision == s["expected"]
fired = ", ".join(r.rule_id for r in v.fired) or "—"
```